Chiara, who curates plugins for an architecture studio, is puzzled. A check of her zipped collection reports one plugin as not found, yet she can open its GitHub repository in her browser, where she is signed in.

The repository is private, and that explains the result. Validate Plugin Marketplace Archive (`POST /v1/organizations/plugin_marketplaces/validate_archive`) fetches plugin sources that lie outside the marketplace anonymously from GitHub. A private source is therefore reported as not found or as needing a GitHub sign-in. A plugin source on any other host is treated differently: validation does not fetch it at all, and the report notes that it will be checked when the marketplace actually synchronizes into claude.ai. For such a plugin, Chiara's report does not confirm the content.

The endpoint belongs to the Plugins API, available to Claude Enterprise organizations only, and not to Claude Platform (Claude Console) organizations or organizations with HIPAA readiness enabled.